**I was about to wire a click handler onto the Claude button's `<a>` so it sends a POST. Is there a cleaner way?**

There is. The Claude button for Claude Platform OAuth (a beta) is `<a class="claude-button">` by default, but a route that needs a form submission gets a submit button in place of the link. Make your route the form's action, and keep the same logo and words inside the button:

```html
<form action="/claude/billing/link" method="post">
  <button type="submit" class="claude-button">
    <!-- the same Claude logo <svg> that the link version holds -->
    Link your Claude organization
  </button>
</form>
```

The same styles apply, for sign-in and Linked billing alike. Check your Content Security Policy too: if it has a `form-action` directive, add `https://auth.claude.com`, because your route redirects there.